`$OUTPUT_DIR` is the directory that the Claude API's code execution tool gives each shell command for files that should come back to your application. Every `bash_code_execution` call (the sub-tool that runs shell commands) receives its own new, empty directory under that variable. Once the command finishes, the files at the directory's top level are captured, and each one appears as a `file_id` entry in the `content` list of the command's result. Anything written to another location remains in the sandbox container and is not returned.